**How has JPMorganChase's Asset & Wealth Management business been organizing its teams?**

As of November 9, 2026, when Anthropic wrote about JPMorganChase's expansion of Claude Code, the Asset & Wealth Management business was forming small, empowered teams. Each brought the people with the deepest business insight and the boldest ideas together with the firm's technology and product experts. Anthropic said the arrangement was helping them build and deliver customized client investment solutions at scale more easily.